# Code review: a Claude Managed Agents client with custom tools and an MCP server

The pull request updates a client for Claude Managed Agents on the Claude API. It adds the field below to session creation, puts permission policies on the agent's custom tools (tools whose calls the application runs), and stores a token for an OAuth-protected MCP server.

```json
{ "async_tools": {"type": "enabled"} }
```

**The async setting needs a matching handler change.** The value is correct for turning on async tools, a beta feature that lets the agent carry on and reply to messages while tool calls are in progress. Async tools also change how the client answers tool calls, and the tool handler in this pull request is untouched. Check it against the "Async tools in Claude Managed Agents" guide before merging.

**The handler runs every custom tool call it receives.** Custom tools have supported permission policies since December 9, 2026. Under `auto` the server checks each call, and under `always_ask` you approve each one yourself. Because the application executes these tools, it must run only the calls that are allowed.

**The deploy job uses an older `ant` CLI.** API responses now show `always_allow` on custom tools that have no policy. Update `ant` before the next `ant apply`.

**The stored MCP token may be avoidable.** Workload authorization grants, in beta as part of agent identity, let an agent on the Claude API call an OAuth-protected MCP server as itself, and you store no secret. Using them starts with an access request at https://claude.com/form/workload-authorization-grants.